**Rechecking each review run in pr-review-crew**

In Anthropic's pr-review-crew quickstart, a workflow on the default branch can recheck every review run before your GitHub App sets the approval check `review-crew / people`. It confirms the run's file, pull request, branch and head, and recomputes the critical areas using the default branch together with GitHub's own changed-files list. A changed base is treated as doubt, and the App's earlier count is never reduced. This happens at the start of each review run, with the check waiting, and once more after the run ends. The workflow is the hard gate, `gate.yml`.